Which format does the next step of your program expect, serialized JSON or an ordinary dictionary? A Claude API message in the Anthropic Python SDK is a Pydantic model, so it may need converting before you pass it along. For a plain Python dict, the method is `to_dict()`. For the serialized form of the model, the method is `to_json()`.

```python
message = client.messages.create(
    model="claude-opus-5-6",
    max_tokens=1024,
    messages=[{"role": "user", "content": "Hello"}],
)
as_dict = message.to_dict()
as_json = message.to_json()
```